A user may want Claude to check in every time it is about to use one particular tool from a connected app. The permission setting in the message box (Auto or Manual) covers an entire conversation, but there is also a control for a single connector tool. Setting that tool to "Always ask" does the job, because Claude is built to request permission ahead of every use of it.